**Q: Someone sent me a transaction hash and honestly I can't follow what moved where. Is there anything in the TRES Finance plugin for Claude Code that would walk me through it?**

Use the `tres-tx-story` skill. It analyzes a blockchain transaction by its hash and gives you two outputs. One is an animated flow diagram in SVG format that shows all of the asset movements in the transaction. The other is a plain-language explanation of what happened. If you also want the transaction recorded in the TRES Finance ledger, a separate skill in the same plugin, `tres-explorer-tx-to-ledger`, parses on-chain data into a structured ledger entry.